Visitors to a science museum can ask an exhibit guide questions on their phones, and some chats run all afternoon. The developer wants the server to hold each chat between questions and is unsure what the opening call should contain.

On Claude's Messages API this is a message thread (beta), which stores a conversation briefly so later turns send only new messages. When you set `thread` yourself, the first turn is a create request: everything you would send without a thread, plus `thread` and the beta. In the Python SDK:

```python
SYSTEM = "You are a museum guide."
history = []  # your own copy of the whole conversation
new_messages = [{"role": "user", "content": "How old is this fossil?"}]

reply = client.beta.messages.create(
    model="claude-opus-5-6", max_tokens=16000, cache_control={"type": "ephemeral"},
    system=SYSTEM,
    messages=history + new_messages,
    thread={"type": "create"},
    betas=["message-threads-2026-08-12"],
)
```

The API stores the conversation, including Claude's reply, under `reply.id`. Keep `history` anyway, because a thread expires 5 minutes after its last request.